**Edits that landed on the current branch**

A mobile developer expects Claude to work in a separate copy of his repository so that his own branch stays untouched. One afternoon he started a session in Claude Desktop's Code tab, skimmed past a notice and later found Claude's changes in his project folder.

The separate copy is a worktree, and its folder couldn't be set up. Claude Desktop v18.19841.1 (2026-12-01) changed what happens to new local sessions in that case. A session that the user starts usually begins in the project folder instead of stopping, and a notice says so. Claude then edits the user's files directly, on the folder's current branch.

When that notice appears, he should check which branch the project folder is on before asking for changes. He can also change the Worktree location in Settings.